A boutique owner wants ten posts for her summer sale and four design options for each. To her it seems a modest order, and she cannot see why it might stall partway.

The gotchas file of the canva-creator skill, in Anthropic's small-business plugin, does the arithmetic. According to that file, Canva caps API usage at 100 requests per minute per token, and each design costs about 5 calls, covering autofill (filling the template), export and polling. Ten calendar rows with 4 candidates per row make 40 designs, which comes to about 200 API calls. The file adds that the math gets worse with parallelism.

For this reason the skill has Claude state a budget before generating anything, ask whether to proceed at the default of 3 candidates per row, and pause between rows.